A robotics startup wants its four-person test group left out of prompt screening. The admin picks the group's role as exempt, yet one tester's requests still show up at the screening service.

The startup is a Claude Enterprise organization using Inference hooks, which route governed prompts to its AI security server for an allow or deny verdict. Exclusions are the control for leaving people out, and they exempt a member only when two things are true together: the member is set to **Custom roles**, and the member is assigned a role chosen for exclusion. Meeting one condition alone exempts nobody.

The admin checks the tester on both counts, setting the account to **Custom roles** if it is not and assigning the chosen role if it is missing.